Every question in a board-game rules helper carries the whole rulebook along with it, because the developer pastes the document into each request. Rulebooks for short-lived promotional games are also tracked in a spreadsheet so that someone remembers to clear them out.

The Claude Files API covers both habits. The developer uploads a file of a supported type and then references it in messages. Download is part of the API as well, and so is expiration, through `expires_in_seconds`, which suits the promotional rulebooks.

Before uploading, she confirms that her rulebook format is among the supported types at `https://platform.claude.com/docs/en/build-with-claude/files.md`, where upload, download, expiration and referencing are all described. An older sample she found online mentions `files-api-2025-04-14`; code built on that has documented migration steps on the same page, which she follows before reusing any of it.